**The Exchange of Rights in the claude-tag-plugins Contributor Agreement**

The claude-tag-plugins repository on GitHub holds plugins that connect the @claude agent to common SaaS services. Contributions to it are governed by the Individual Contributor License Agreement (CLA) v2.2, which describes the project as owned and managed by Anthropic, PBC. Anthropic must have a signed CLA on file from each Contributor, and the stated reason is to clarify the intellectual property license that comes with a Contribution.

The agreement works as an exchange. The Contributor accepts terms that cover Contributions submitted to Anthropic both now and in the future. Section 2 sets out one of the central grants: a copyright license to Anthropic and to recipients of software that Anthropic distributes. That license is perpetual, worldwide, non-exclusive, no-charge, royalty-free and irrevocable. Its holders may reproduce the Contributions, prepare derivative works of them, publicly display them, publicly perform them, sublicense them and distribute them, and the same permissions extend to the derivative works.

Anthropic's side of the exchange is a limit on use. The company agrees not to use Contributions in a way that is contrary to the public benefit or inconsistent with its bylaws. The bylaws that count are those in effect at the time of the Contribution.

What the Contributor keeps is also spelled out. Apart from the license granted to Anthropic and to recipients of the software it distributes, the Contributor reserves all right, title, and interest in the Contributions. The agreement states that it leaves unchanged a Contributor's rights to use their own Contributions for any other purpose, and it describes itself as protecting the Contributor as well as Anthropic and its users.